Claude Managed Agents, Anthropic's suite of agent APIs, and NVIDIA OpenShell, NVIDIA's open source secure runtime, are outer layers in Anthropic's layered account of agent protection. Protection starts with safeguards inside the model. The two products then add limits that sit outside the model and apply to what the agent does. Anthropic says each layer is designed to enforce its limits independently, so that protection doesn't depend on any single layer. The layers are also modular, letting companies adopt those that fit their setup.